Cycle 3 of the build in Anthropic's StockPilot workshop starts by running eval task F2, the promo reorder with forecast, and looking for the confidence value. Participants ask Claude Code, "Where does the number get lost?" The suggested path enables the `forecasting` skill and drops the `forecast_demand` tool, after which the participant decides how, or whether, a second agent gets involved. Two tasks verify the result:

```bash
uv run evals --agent starter --task F2,R7
```